Tool use with Claude asks an engineer who has classical API experience for three familiar steps: define the schema, handle the callback, return a result. On the Claude API it can be integrated the way any other typed interface would be. One element is new. The caller on the other side is a language model, which looks at the conversation and chooses which function to call and when to call it.